**Our OpenTelemetry export from Claude Desktop shows `cache_creation_5m_tokens` and `cache_creation_1h_tokens` as 0 on every API request event. Does that mean nothing is being cached?**

Not by itself. Both values report `0` in the API request event when the LLM gateway doesn't return the provider's `cache_creation` object. For Claude Desktop on 3P (third-party), have the gateway return that object inside `usage`, with its two fields, `ephemeral_5m_input_tokens` and `ephemeral_1h_input_tokens`.

To find out whether prompt caching is working, use a different check. Read `cache_read_input_tokens` in the usage fields that the gateway returns or logs. After the first request of a session, it should be well above zero on most requests.